An iOS developer is chasing a bug in a sign-up form: in landscape, the keyboard hides the submit button. He has been rotating the simulated phone and pressing keys himself, then describing the results to Claude.

Code in Claude Desktop can take over those steps. Version v3.6556.1 (2026-10-22) gave Claude more control of the iOS Simulator. It added the ability to press keys such as Return, Delete and the arrows, to rotate the simulator, and to show or hide the on-screen keyboard.

In a Code session, the developer can ask Claude to rotate the simulator, bring up the on-screen keyboard on the form and press Return. Claude can then hide the keyboard again, so the layout can be compared with the keyboard up and down.